**Q: Public client vs confidential client: what's the difference, and does it change my Zoom OAuth setup?**

The difference is whether the app can keep secrets. In the terminology of the `zoom-oauth` skill, part of the Zoom plugin for Claude in anthropics/knowledge-work-plugins, a public client can't keep secrets, and the examples given are mobile apps and SPAs (single-page apps). A confidential client can keep secrets, with backend servers as the example. The label does change the setup, because the skill tells public clients to use PKCE (Proof Key for Code Exchange). Its flow chart attaches the same condition to the authorization code flow: add PKCE if the app is a public client.